Printing Claude's answer in PHP takes a lookup, because a message returned by the Anthropic PHP SDK keeps its blocks in `$message->content`. The code picks out the block that carries text and echoes its `text` property with null-safe access. Here `$message` is the result of `$client->messages->create()`:

```php
$textBlock = array_find($message->content, static fn ($block): bool => $block instanceof \Anthropic\Messages\TextBlock);
echo $textBlock?->text;
```

The `instanceof` test names the type being sought, `\Anthropic\Messages\TextBlock`.